Between vineyard visits, an agronomist named Luc collects soil readings as data files in one folder per season. He works on a Mac at his desk and carries an iPad in the field. He asks whether a single database tool runs on both devices and can treat a season's folder as something to query.

The Supersql app matches that description, according to the supersql-app skill in the Supersql plugin on the Claude marketplace. The skill describes the app as a SQL client and database client for Mac, iPhone and iPad. It handles Postgres, SQLite, DuckDB and data files. In the app, a folder opens as a project, and the data files in that folder appear as tables. Luc would open a season's folder and find his readings as tables. If he wants Claude to reach his own databases, the listing specifies the app on his Mac.